A user who types "go ahead" or "set us up" is asking for work to keep moving, and that is all such words do in the Claude for Manufacturing plugin. The same goes for "carry on" and "use what you have." If a draft has not been displayed to the user in full, none of these phrases approves it. The plugin's shared `approval-gates.md` file calls this category generic continuation and states that it is not approval of a draft.